**My agent's permissionMode stopped applying inside the plugin**

*I have a subagent whose file sets `permissionMode` and `mcpServers`. I copied it unchanged into my Claude Code plugin, assuming plugin agents support every field that project agents do. The prefixed version doesn't seem to honor them.*

That assumption is the problem. Agents supplied by a Claude Code plugin ignore four fields: `permissionMode`, `hooks`, `mcpServers` and `initialPrompt`. Your plugin's copy disregards both settings you mentioned.

So when you clean up after migrating, don't delete that agent's original file in `.claude/agents/`. The same goes for any agent file there that sets one or more of those four fields. Claude will see the kept original and the plugin's copy as two subagents, for example `reviewer` and `my-plugin:reviewer`.